`DeletedTelemetryDestinationWorkspace` is the object that the Claude API's Remove a Telemetry Destination Workspace endpoint returns with status 200. It confirms that a workspace was removed from a telemetry destination's workspace list and has three fields: `type`, which is `"telemetry_destination_workspace_deleted"`; `telemetry_destination_id`, the destination's `tdst_...` ID; and `workspace_id`, the `wrkspc_...` ID of the removed workspace. With placeholder IDs, the response looks like this:

```json
{
  "telemetry_destination_id": "telemetry_destination_id",
  "type": "telemetry_destination_workspace_deleted",
  "workspace_id": "workspace_id"
}
```